`GET /v1/organizations/plugin_marketplaces`, the List Plugin Marketplaces endpoint of the Claude API, returns the plugin marketplaces that Plugins live in. Results arrive newest first and include two kinds of marketplace: those the organization owns and the personal ones belonging to its members. The endpoint is part of the Plugins API, which serves Claude Enterprise organizations only. Claude Platform (Claude Console) organizations and organizations with HIPAA readiness enabled cannot use it.

```bash
curl https://api.anthropic.com/v1/organizations/plugin_marketplaces \
    -H 'anthropic-version: 2026-10-21' \
    -H "Authorization: Bearer $ANTHROPIC_API_KEY"
```